# Checklist for an administrator planning a Claude rollout

Work through these four checks when gathering facts for a rollout plan.

- [ ] **Note the on-premises option.** Claude can run on premises via AWS AI Factories. Under this arrangement you reach Claude's family of models in your own data center, and the infrastructure is built and operated by AWS.

- [ ] **Record label support.** If your organization uses Microsoft Purview sensitivity labels (MIP), note that Claude Enterprise supports them.

- [ ] **Separate beta tools from tools that have left beta.** One Anthropic announcement, "Build live dashboards and animate explainers with Claude," changed the status of five tools. Claude Dashboards, for live dashboards, and Claude Motion, for animated explainers, were released in beta. Docs, Slides and Design left beta and reached every Claude plan, including Free.

- [ ] **Collect evidence on value, with its sponsor named.** For engineering teams, there is an IDC study of Claude Code. It examined how four enterprises use Claude Code across the software development life cycle and what value they have realized. When you cite it, state that Anthropic sponsored it and that it covers four enterprises.

Keep each item tied to the product it describes. Purview label support was announced for Claude Enterprise, the IDC findings are about Claude Code, and availability on every plan was announced for Docs, Slides and Design.